The Data Engineering plugin in the Claude plugin marketplace keeps a cache of what it finds while analyzing a data warehouse. Two kinds of information are stored: patterns it has discovered and mappings from tables to concepts. Its marketplace listing says this caching makes repeated analysis get faster over time.